Helen is drafting API docs in one Claude Code conversation while another runs a long refactor as a background session. She wants to look in on the refactor without losing the docs conversation.

Typing `/resume` and choosing the running session does this in Claude Code v2.1.285 or later. Her current conversation moves to the background, the terminal attaches to the running session, and Claude Code prints `Opening "<title>", running in the background (<id>)`. Pressing `←` on an empty prompt returns her to agent view, which also lists the conversation she left.

The switch requires that the current conversation can move to the background. When it can't, for example because she is already attached to a background session or session persistence is off, `/resume` prints how to open or stop the running session instead.